Attachments added in the Claude app during Remote Control, the feature that drives a local Claude Code session from your phone, reach that local session. Claude sees attached photos directly as part of your message. Claude Code also saves each photo under `~/.claude/uploads/` and tells Claude the saved path, so Claude can copy the image into files it creates. Other files are downloaded to your machine by Claude Code and passed to Claude as `@` file references.